**`healthy` and `last_checked_at`**

`healthy` (Boolean) and `last_checked_at` (String) appear in the `active`, `available` and `draining` status blocks of the `anthropic_beta_external_storages` data source in the Anthropic Terraform provider. `healthy` says whether the bucket passed its latest recorded check, and `last_checked_at` gives the time of that check in RFC 3339. Do not use `healthy` for monitoring, because it can stay `true` after the bucket stops working.